A film-production tool breaks a screenplay down by handing props, locations and cast lists to separate Claude subagents, helper agents that the main agent spawns. The developer is about to test a different model and a revised prompt over several rounds, and his logs show only the main agent's messages.

The `/claude-api hillclimb` workflow, which repeatedly edits an app and re-runs a fixed eval, calls for two confirmations before the loop starts on a flow like this. First, the parameters being tuned (model, effort, prompt) must actually reach every subagent. Second, the traces, the recorded transcripts of each run, must capture the subagents' turns.

The reason is that a setting can fail to propagate silently. If the props subagent keeps its old model, nothing announces it, and every round spent on that knob is a no-op. His logs fail the second check, so he fixes them first.